**Q: Two of my Claude Approvals rules match the same PR and pass different input values to one classifier. I assumed Approvals picks one and runs once. Right?**

Only if the input has a `merge` key. An input is a value that a rule sets for a classifier run, and in Claude Approvals (public beta on Team and Enterprise plans), omitting `merge` gives each requested value a separate billed run.

Setting `merge` in `def.yml` produces one run. With `left` or `right`, it uses the word that stands earlier or later in `values`. With `min` or `max`, it uses the smaller or larger number. With `list`, it gets every word asked for.

```yaml
inputs:
  rigor: { values: [quick, thorough], merge: right, default: quick }
```

Here, if one rule asks for `quick` and another for `thorough`, a single run uses `thorough`.